A standing check on Claude prompt caching is a test or monitor that keeps verifying cache hits after setup, and it beats a one-time look. One form is monitoring on the response `usage` fields. Another is an integration test that sends the same Claude API request twice and asserts on the second response, shown here in Python:

```python
# response: the result of the second identical request
assert response.usage.cache_read_input_tokens > 0
```

The `usage` fields deserve a fresh look whenever prompt-assembly code changes.